Anthropic's text watermark can be lost through settings that a developer never wrote. A framework or client library might fill in the sampling parameters `temperature`, `top_p`, or `top_k`, and a non-default value might leave output unmarked on Claude Opus 4.6, Claude Sonnet 4.6, Claude Opus 4.5, Claude Sonnet 4.5, Claude Haiku 4.5, and Claude Opus 3 (model access on request). Anyone who needs the watermark should inspect the library's settings and the request body it sends to the Claude API, then remove any of the three that it sets.